An IT risk manager at a law firm is filling in a table of which components of a legal agent can see original documents, reach connected systems or save output.

The security model of the managed-agent cookbooks in Anthropic's anthropics/claude-for-legal repository splits workers into three tiers. Readers handle the raw, untrusted documents. Analyzers receive structured JSON from readers, apply rules from the user's configuration and have MCP read access for verification, but no Write. Writers produce the final output, are the only tier with `Write`, and never see raw documents. The orchestrator, the agent that calls the workers, holds no Write and reads no raw documents: "It routes, it does not handle." In his table, no component both sees raw documents and holds `Write`.